**Due-diligence memos that come up thin**

Analysts at an acquisitions advisory tool file Claude's memo as the only record of a stack of supplier agreements. One memo omitted several minor obligations, and the developer's first idea was to demand a page count.

Claude Opus 5.6 writes more concisely than Claude Opus 5.5, and in rare cases it is too terse for detailed work such as legal review. A system prompt addition that drops length targets and forbids omissions addresses this:

```text
Do not set yourself a word, page or item target. Keep each point tight, but never shorten the work by leaving points out: the reader uses it as the full record and will not re-read the sources, so anything omitted is lost to them. Keep any summary short and let the body run as long as the material needs.
```

Add it only where detail is missing, because it makes responses longer and more expensive, and introduce it in new conversations.